**"Claude ended this conversation" in Claude Code**

If a prompt in an interactive Claude Code session comes back with `Claude ended this conversation. Start a new session (or /clear) to continue.`, the session is locked. Most commands give the same reply. You can still use `/feedback`, `/help`, `/resume`, `/clear`, and `/exit`, and nothing else runs. To keep working, start a new session or run `/clear`, as the message says. The lock is the result of Claude ending the session with the `EndConversation` tool.